A weather-alert service sends its Claude requests with an `anthropic-workspace-id` header, and its developer now wonders how to name that same workspace inside an AWS policy. A first draft left the region blank, and that is wrong for Claude Platform on AWS. The IAM resource type is `workspace`, and its ARN (the identifier AWS uses for a resource) follows this pattern:

```text
arn:aws:aws-external-anthropic:{region}:{account-id}:workspace/{workspace-id}
```

The region segment is never empty. It holds the region to which the workspace is bound. The last segment takes the tagged workspace ID, which starts with `wrkspc_`. No separate lookup is needed for it, since it is the very value the service already puts in the `anthropic-workspace-id` header.